**`CLAUDE_CODE_EXTRA_BODY`**

`CLAUDE_CODE_EXTRA_BODY` is a Claude Code environment variable whose value is a JSON object. Claude Code merges that object into the top level of the bodies of its model requests. Some requests outside the conversation, such as `/model` checks, are excluded from the merge. The variable is useful for passing provider-specific parameters that Claude Code doesn't expose directly.